**Pre-flight items before the first request from a new staff org**

*Experienced with the API, new to multi-org setups. The portal created our internal organization for EFS. I assume billing and inference settings mirror the parent?*

Don't count on either. An internal organization created in the Verification Portal for Enterprise Frontier Safeguards (EFS, in beta) is a separate organization for your staff's Claude use, and it can't send requests until it has credits or a contract of its own.

If your company uses US-only inference, go through the new organization's workspaces and check that each one has the setting before any requests go out. When the portal says that it copies zero data retention (ZDR) to the organization, also wait until Legacy ZDR is on, since earlier requests are retained.